An account manager remembers a quarterly review deck that he keeps in his Plus AI workspace. He wants to pull it up while talking to Claude and look at the slides before he sends anything to the client.

Plus AI MCP, the Claude marketplace plugin for creating and editing PowerPoint presentations with Plus AI, addresses both parts of this. It can find and use existing PowerPoint files in the user's Plus AI workspace, so once his Plus AI account is connected he can ask for the review deck from Claude. It can also preview slides, with one condition: previews work only in compatible Claude interfaces. If the interface he is using is not compatible, he cannot count on a preview there. The plugin also exports editable PowerPoint files and PDF files.